**Why polling for matching version pointers can run forever**

A Plugins API script that loops until `served_version_id` equals `latest_version_id` may never finish. In Claude Enterprise, a plugin version that is stored and waiting for its content scan is not guaranteed to be served: a failed scan or an upload that cancels the wait can prevent it. When things go well, nobody normally has to select the version. The requirement, with scanning on, is a status of `completed` and an assessment of `pass` or `warn` in that version's `content_scan`.